The Python expression below extracts the text of a Claude response on Amazon Bedrock from its content parts, the pieces that make up the response:

```python
text = "\n".join([p["text"] for p in parts if "text" in p])
```

It keeps every part that has a "text" key, skips the others, and joins what remains with newlines. Collecting the text this way is more robust than code that assumes the first part is always text.